**Managed Agents: which event names should my handler know for an inventory lookup tool that runs on our servers?**

Two of them, one in each direction. After you declare the lookup on the agent as a custom tool (`type` `"custom"`), Claude Managed Agents notifies your application of each call with an `agent.custom_tool_use` event. When the call is allowed, your server performs the lookup and reports the outcome by sending a `user.custom_tool_result` event. The prefixes match the flow: the `agent.` event comes to you from the agent, and the `user.` event is the one that you send back. The Messages API has a separate mechanism, with `tool_use` and `tool_result` content blocks in place of these events.